**"Select files thoughtfully" in Claude's GitHub integration**

"Select files thoughtfully" is one of the best practices for adding GitHub repository content to a Claude project, a workspace in which several chats share the same background documents. The practice has two parts: include the files that are central to your task, and stay within token limits while doing so. You make the choice in the GitHub integration's file browser before selecting **Add files**, and this option exists only in private projects.